**Why blocking a parent label is not enough in Claude**

To cover a whole family of Microsoft Purview sensitivity labels, an organization has to add each sublabel individually, in addition to any parent label it picks. The reason is that a block on a parent label doesn't extend to the sublabels beneath it. This rule applies to sensitivity label blocking, the best-effort Claude Enterprise public beta that Anthropic announced on November 18, 2026 to keep Claude from reading labeled Microsoft 365 files and email.